An effort level takes over from the token number when Claude Messages API code gives up its fixed thinking budget. The `budget_tokens` field comes out, the `thinking` type becomes `"adaptive"`, and the developer chooses the effort level that controls depth and cost. Expect some differences in behavior afterward. These steps make up the move from extended thinking, which is deprecated and rejected by Claude 4.7 and later models, to adaptive thinking.

```json
{"type": "adaptive"}
```